`event.type` is what a Python client for Claude Managed Agents (beta) branches on, in place of the Claude Agent SDK's `agent.query(...)` and `agent.receive_response()`. The client opens the stream first and sends `user.message` inside it. It joins the text blocks of `agent.message`, replies to `agent.custom_tool_use` with a result, and leaves on `session.status_idle` only when the stop reason is `end_turn`.

```python
with client.beta.sessions.events.stream(session.id) as stream:
    client.beta.sessions.events.send(session.id, events=[{
        "type": "user.message",
        "content": [{"type": "text", "text": "What's the weather in Tokyo?"}],
    }])
    for event in stream:
        match event.type:
            case "agent.message":
                print("".join(b.text for b in event.content if b.type == "text"))
            case "agent.custom_tool_use":
                ...  # run the tool, send user.custom_tool_result
            case "session.status_idle":
                if event.stop_reason and event.stop_reason.type == "end_turn":
                    break
```